Claude is the default AI tool for Asana employees, and it is connected to the platforms they work in, including Google Drive, Slack, and Asana itself. Arnab Bose, Asana's Chief Product Officer, said that people take unstructured data, such as an idea, a Slack conversation, a Zoom meeting recording, a Databricks report, or information from Google Docs, and talk it through with Claude. They can then move all of it into the structure that Asana provides with projects and tasks.